**Q: `ValueError` in the middle of `for event in stream`, eager tool input on. Can I tell Claude its JSON was bad with an error `tool_result`?**

Not in this case. With `eager_input_streaming` enabled, the Anthropic Python SDK raises `ValueError` from the stream iterator when a tool's input is JSON it cannot parse at all. That happens before the `tool_use` block finishes, which leaves you without a `tool_use_id` for a `tool_result` to reference. Send the same turn again instead, with a limit on retries.

Since iteration is where the exception appears, the `try` must enclose the stream:

```python
json_retries = 0
while True:
    try:
        with client.messages.stream(
            model="claude-opus-5-6", max_tokens=64000, tools=tools, messages=messages,
        ) as stream:
            for event in stream:
                ...
            response = stream.get_final_message()
        json_retries = 0
    except ValueError:
        json_retries += 1
        if json_retries > 2:
            raise
        continue
    ...  # handle response.stop_reason
```